Claude Opus comes in seven versions on Claude Platform on AWS:

| Version | Model ID |
| --- | --- |
| Claude Opus 5.6 | `claude-opus-5-6` |
| Claude Opus 5.5 | `claude-opus-5-5` |
| Claude Opus 5 | `claude-opus-5` |
| Claude Opus 4.8 | `claude-opus-4-8` |
| Claude Opus 4.7 | `claude-opus-4-7` |
| Claude Opus 4.6 | `claude-opus-4-6` |
| Claude Opus 4.5 | `claude-opus-4-5` |

Claude Opus 4.5 is deprecated, and it is the only one of the seven with that status.